One value appears twice, under two field names, in a Claude Messages API tool exchange. In the `tool_use` block, which represents the tool call, `toolu_abc123` is stored as `id`. In the `tool_result` block, which the caller writes to return the output, the same string is stored as `tool_use_id`. That shared value pairs the result with its call, and a shell script can pull it out with `jq` before building the result block:

```bash
call_id=$(echo "$response" | jq -r 'first(.content[] | select(.type == "tool_use")).id')
```